**Q: Claude Code just made a mess of several files. How do I roll back?**

Press `Esc` twice to rewind to an earlier state, or simply ask Claude to undo the changes. This works because Claude Code takes snapshots, called checkpoints, of the files that Claude edits, and those snapshots let you restore the files.

Two limits apply. First, checkpoints cover only file changes, so other effects, such as a call to a remote API or a deployment, aren't reversed by rewinding. Second, a restore skips symlinked and hard-linked files. If any of the affected files are links of either kind, the rewind won't bring them back.